`client.organization.workspaces.archive` in the Anthropic Python SDK archives a Claude Platform workspace through the Admin API. It takes the workspace ID, which starts with `wrkspc_`, and returns the workspace with fields including `id` and `archived_at`. Archiving a workspace can't be undone. The client below reads an Admin API key from `ANTHROPIC_API_KEY`.

```python
client = anthropic.Anthropic()

workspace = client.organization.workspaces.archive("wrkspc_01JwQvzr7rXLA5AGx3HKfFUJ")

print(f"id: {workspace.id}")
print(f"archived_at: {workspace.archived_at}")
```